Two days remain before a game jam deadline, and Sunniva, a nursing student who makes games on weekends, has no time to replay every route of her RPG Maker MV entry. She wants a list of what is broken, along with directions she can follow in the program she already has open.

One command in oasis-b's Living World Kit Lite for RPG Maker plugin is built for that job:

```
/bug-hunt
```

According to the plugin's listing, `/bug-hunt` finds bugs in the RPG Maker project and explains how to fix each one in the editor. The second half matters to Sunniva, because every bug comes with an explanation of its repair in the RPG Maker editor. The listing also calls the plugin read only, so she applies the corrections herself.